**`anthropic_beta_memory` (Terraform data source)**

`anthropic_beta_memory` is a data source in the Anthropic Terraform provider. It reads one memory, which is a text document kept at a path inside a memory store. The provider installs from the source address `anthropics/anthropic` and is in public beta, so Anthropic warns that breaking changes may require updates to a configuration.

```hcl
data "anthropic_beta_memory" "example" {
  memory_store_id = "memstore_..."
  memory_id       = "mem_..."
}
```